**Q: Before I run `/maker-setup` from the cwc-makers plugin, what exactly is Claude going to do to my machine and my device?**

You start by plugging the M5Stack Cardputer-Adv in over USB-C and typing the command in Claude Code:

```
/maker-setup
```

Claude first clones the `moremas/build-with-claude` repository from GitHub. It then detects the connected device, flashes UIFlow 2.0 firmware onto it, and installs the app bundle of Claude Buddy + Hello + Snake. Flashing means writing firmware to the device. Claude also walks you through pressing the download-mode button on the back of the Cardputer-Adv, which is the one physical step in onboarding.